An on-call manager named Grace has two worries about an unattended bug-fixing agent: that it might send data to an arbitrary website, and that it might mark errors as solved on its own.

The Sentry autofix quickstart in anthropics/claude-quickstarts limits both. Its Claude Managed Agents environment denies egress, meaning outbound network traffic, except to GitHub, package registries and the Sentry MCP server. The web tools are off.

Of Sentry's tools, only the ones that read are enabled, plus Seer, Sentry's root cause analysis feature. The agent allowlists five MCP tools: `get_sentry_resource`, `find_organizations`, `search_issues`, `search_events` and `analyze_issue_with_seer`. As a result, the agent can't resolve or reassign issues itself. Sentry resolves an issue when a release contains the merge commit of the pull request that a person reviewed and merged.